**Questions and answers: exploring the Claude for Foundation Models package**

*Is there a complete program to learn from?*
Yes. The repository for Claude for Foundation Models, the beta Swift package that connects Claude to Apple's Foundation Models framework, contains `Examples/ClaudeExample`. It is a runnable command-line target that streams a chat turn to the terminal. You need a macOS 27 host to run it.

*Can the example search the web?*
Passing the `--search` flag enables server-side web search for the turn.

*Where do server-side tools go in my own app?*
They are supplied when you create a `ClaudeLanguageModel`, the object you pass to a `LanguageModelSession`. Its initializer has a `serverTools` parameter for them.

*What else can the initializer configure?*
In addition to `name` for the model and `auth` for the credential, it takes `timeout` and `baseURL`. When `baseURL` is omitted, the value is `https://api.anthropic.com`.

*Which public types will I meet?*
The package's surface is its conformance as a Foundation Models provider, plus types for configuring that provider and reporting on it. `ClaudeLanguageModel`, `ClaudeModel`, `AuthMode`, `ClaudeServerTool`, and `ClaudeServerToolActivity` are among them.

*Can I treat it as a Swift wrapper for the whole Messages API?*
No. It is not a general-purpose client for the Messages API. Developers who want to call that API directly from another language should use the Client SDKs.